# Questions and answers: when a `SpareProcess` fails (TypeScript Agent SDK)

**What is a `SpareProcess`?**
It is the handle that `prewarm()` returns: a started Claude Code process with no session attached, claimable once. It is alpha, needs TypeScript Agent SDK v0.3.282 or later, extends `AsyncDisposable`, and exposes `claim()`, `claimed`, `exited` and `close()`.

**How do I learn whether a claim succeeded?**
Watch the `claimed` promise. On acceptance it resolves with `{ cwd, sessionId, parkedMs?, sdkMcpSettled }`. It rejects in three cases: Claude Code refused the claim, the process exited or was closed beforehand, or the session is running without the `model` or `maxThinkingTokens` you requested.

**Should every rejection trigger a fallback to `query()`?**
No. If the message starts with `option_not_applied`, a session is live and only the requested `model` or `maxThinkingTokens` is missing. For any other rejection the prompt hasn't run, and `query()` is the way to start the session.

**Why would Claude Code refuse?**
Two examples are a folder that doesn't exist and a folder whose project settings set `env`, `agent`, or `model`.

**What does `not_claimed` mean in my output?**
It is the prefix of the error result given to a prompt that `claim()` had already sent when the refusal came. The `Query` returned by `claim()` throws afterward, so put its loop inside a try block to carry on.

**What if a spare dies while idle?**
The `exited` promise settles whenever the process ends, claimed or unclaimed. Replace a spare that exits before you claim it.

**What does `close()` do?**
It terminates the process. Called ahead of a claim, it discards the spare and causes `claimed` to reject.